**Save with none selected** is a button under **Monitoring** in **Organization settings > Data and privacy** that saves an empty **Content capture** selection for Cowork's OpenTelemetry events (Team and Enterprise plans). It's for organizations where the checkboxes show and no selection is saved yet, and it appears once other changes are saved. A saved selection counts as set even when every checkbox is clear.